After moving a newsletter summarizer from Claude Opus 4.6 to Claude Opus 4.7, a developer notices that the same articles now count as more tokens, although both models charge $5 per million base input tokens on the Claude API. The tokenizer, which splits text into the tokens that are billed, has changed.

Claude 4.7 and later models and Claude Mythos Preview use a newer tokenizer. It contributes to their improved performance on a wide range of tasks, and it produces approximately 30% more tokens for the same text. Claude Sonnet 4.6 and earlier models use the previous tokenizer. The exact increase depends on the content and workload shape, so 30% is a starting estimate. The developer should compare token counts for the newsletter's own articles and put those into the budget alongside the per-token price.